# Dotfile Audit: Four Exports That Affect `ant` Credentials

A developer's Linux shell startup file had collected the lines below. Each is read here for its effect on Anthropic's `ant` CLI, the Claude API SDKs and Claude Code.

```sh
export XDG_CONFIG_HOME="$HOME/dotconfig"
export CLAUDE_CONFIG_DIR="$HOME/claude-work"
export AWS_REGION="<region>"
export ANTHROPIC_GOOGLE_CLOUD_LOCATION="<location>"
```

**`XDG_CONFIG_HOME`** moves the folder where `ant` saves profiles (logins from `ant auth login`). On Linux and macOS it becomes `$XDG_CONFIG_HOME/anthropic` in place of `~/.config/anthropic/`, holding `configs/<profile>.json` for settings and `credentials/<profile>.json` for tokens. The Python, Java, Ruby and PHP SDKs keep reading `~/.config/anthropic/`, so they find no login or an older one, and a miss surfaces as a 401 or a credential error. The remedy is to export `ANTHROPIC_CONFIG_DIR` with the `Config dir` value that `ant auth status` shows.

**`CLAUDE_CONFIG_DIR`** matters only when that directory has a profile of its own, named `claude-code-` followed by eight characters. In that case Claude Code and the Claude Agent SDK stop following `ant`'s profile resolution. Without such a profile, they honor it.

**`AWS_REGION`** is insufficient to select Claude Platform on AWS (`ant` 1.42.0 or later). Selection takes a workspace ID, the `--aws-region` flag or an AWS API key. The usual companion is `ANTHROPIC_AWS_WORKSPACE_ID`; the flag pair is `--aws-region` with `--aws-workspace-id`.

**`ANTHROPIC_GOOGLE_CLOUD_LOCATION`** outranks the AWS settings, so it has to go before this shell can target AWS. The same holds for `ANTHROPIC_GOOGLE_CLOUD_PROJECT`, `ANTHROPIC_GOOGLE_CLOUD_WORKSPACE_ID`, federation variables, `ANTHROPIC_API_KEY`, `ANTHROPIC_AUTH_TOKEN`, `ANTHROPIC_PROFILE` and the `--profile` flag. After the cleanup, `ant auth status` should report AWS as the active credential.